**Q: Python SDK. Where do context management settings go in the request, and which client method?**

They go in the `context_management` parameter of the Messages request, and beta features go in `betas`. The agent loop in the Claude Cookbook context engineering notebook adds each one only when it is set, then picks the method according to whether any betas are present:

```python
kwargs: dict = dict(
    model=MODEL,
    max_tokens=4096,
    system=SYSTEM_PROMPT,
    tools=tools,
    messages=messages,
)
if context_management:
    kwargs["context_management"] = context_management
if betas:
    kwargs["betas"] = betas

if betas:
    response = client.beta.messages.create(**kwargs)
else:
    response = client.messages.create(**kwargs)
```

With betas set, the call goes through `client.beta.messages.create`. Without them, it uses `client.messages.create`. The choice of method depends on `betas` alone, not on whether `context_management` was passed.